Designing a table for his studio's internal Plugin catalog, Lucien needs to know what columns he can fill from his Claude Enterprise organization.

List Plugins (`GET /v1/organizations/plugins`) in the Claude API returns Plugin objects in `data`. An example object, shortened:

```json
{
  "id": "plugin_01JyHfbRkZvD1gW7oTqXc3Ne",
  "type": "plugin",
  "name": "code-review-helper",
  "display_name": "Code Review Helper",
  "components": [
    {"description": "description", "name": "review-pr", "type": "skill"}
  ],
  "latest_version_id": "pluginver_01KaZmQpRsTuVwXyZ2b4c6d8",
  "served_version_id": "pluginver_01K9wPcHd4Rm2Tx8Vq6Ln3Sb",
  "served_version_pinned": true
}
```

Its `type` is `"plugin"`, its `id` is prefixed `plugin_`, and its version IDs are prefixed `pluginver_`. One of its `components` is a `skill`. The full example object also carries `description`, `content_scan`, `created_by`, `marketplace_id`, `owner`, `reach`, `manifest_version` and `organization_installation_preference`, which give Lucien further columns. The Plugins API is not available to Claude Platform (Claude Console) organizations or organizations with HIPAA readiness enabled.